"Find the edge of Claude's evolving capabilities" is a part of the Claude Academy course AI Fluency for Scientists (beta). Because AI capabilities are advancing rapidly, it asks learners to stay adaptive, keep an experimental mindset and think bigger about what is possible. They finish with a first-hand sense of how far AI can go today and a more ambitious version of one of their own ideas.